Direct searching and searching from code execution (dynamic filtering) are the two ways Claude can use the web search tool in the Messages API. A request that uses `web_search_20260209` or a later version and says nothing about the choice gets the code execution route, because the default there is `["code_execution_20260120"]` and not `["direct"]`. Models without programmatic tool calling support need `["direct"]`, or the API returns a 400 error. The field that holds this choice, accepted by every web search version, is `allowed_callers`.